**How do I find out, before I touch anything, whether my organization is allowed to add things to Claude Tag Bundles through the API?**

Ask your Anthropic account team, who can tell you what your organization can change. Some Claude organizations have restricted changes: the Claude Tag API (beta, Claude Enterprise organizations only) won't let them add repositories, plugins, credentials, or domain entries to a Bundle.

Don't test this by removing an entry and putting it back. Several kinds of restricted organization are allowed to remove, and they might be unable to add back what they removed. A successful read is no evidence either, because the checks don't apply to reads.